A platform engineer looks after a very large repository shared by many teams. This month only the authentication folder has changed much, and he wants to check just that part. He also keeps forgetting to start the routine security scan.

Anthropic's Claude Security has a setting for each problem. A scan can be scoped to a specific directory, so he can point it at the authentication folder alone instead of the whole repository. Scheduled scans can also be configured. These recur, and they give ongoing coverage without manual kickoffs, so nobody has to remember to start them.

For the engineer this means two actions in Claude Security: limit a scan to the directory he cares about now, and set up a recurring schedule to handle the routine checks.